`viewer.html.gz` is a file in the anthropics/anthropic-cli GitHub repository, located at `internal/sessions/web/viewer/viewer.html.gz`. It holds the single-file browser viewer for `ant`, the official command-line interface (CLI) for the Claude Platform. The CLI serves this viewer when the following command is run:

```sh
ant beta:sessions connect --web
```

The whole viewer is contained in that one file, which is stored in gzipped form.